An IP paralegal remembers that the firm's tooling has a command for demand letters but cannot recall what to type after it. He types the bare command and wonders whether it will fail or guess wrong.

The command is the cease-desist skill of the ip-legal plugin in Anthropic's anthropics/claude-for-legal repository, and its argument hint reads `<--send | --receive> [context, counterparty, or path to incoming letter]`. The flag picks the mode; the optional part supplies context, the other party, or a path to the letter that arrived.

```
/ip-legal:cease-desist --send
/ip-legal:cease-desist --receive ~/Downloads/incoming-cd-acme.pdf
/ip-legal:cease-desist
```

When neither flag appears, the skill tells Claude to ask once: "Are we sending a cease-and-desist (you're asserting) or triaging one we received (you're defending)?" Claude then dispatches to the mode that matches his answer.